**The new `.tar.gz` archive in a Kubernetes upgrade**

The `.tar.gz` archive of a new self-hosted Claude Managed Agents release is the base for Kubernetes preparation. Extract it, build and push images from it, and tag those images with its release number. Its top directory then receives copies of your server values file, `cma-server-values.yaml`, and of each sandbox values file, such as `cma-values.yaml`. The old sandbox image must remain in your registry, because some existing sessions continue to use it.